A student volunteer named Tomás is building a small helper for his university's rowing club. Members should be able to type one command in Zoom Team Chat and get a formatted reply, but he doesn't know what order the pieces go in.

The team-chat skill of the partner-built Zoom plugin, in Anthropic's knowledge-work-plugins repository, lays out a four-step pattern for slash commands with the Chatbot API:

1. Configure `/yourcommand` in the Chatbot feature settings.
2. The user runs the command in Team Chat.
3. The app's webhook receives `bot_notification` (or equivalent) with the command text.
4. The app parses the arguments and responds with a message card.

For Tomás, step one is configuration on the Marketplace app, and step two belongs to the rowers. The code he writes sits in steps three and four: an endpoint that accepts the event, reads the arguments, and replies with the card.